**Autocomplete-style feature, every delay is noticeable. Will a quick Claude model be too weak for it?**

*My worry is that "fast" means "not smart enough."*

Look at Claude Haiku 5.5, whose model ID in the Claude API is `claude-haiku-5-5`. For speed-critical applications it offers the fastest response times while maintaining high intelligence.

Model choice is among the most direct ways to bring latency down. Anthropic's models differ in capabilities and performance characteristics, so the decision comes down to your own requirements: how much speed the feature needs and what output quality it has to deliver. Weigh those two against each other for your use case and pick the model that fits both best. For a feature where delay is this visible, Claude Haiku 5.5 is the one to evaluate.